**Matching a player's complaint to the right requests**

A player in a text adventure game reports slow replies. The studio's developer has been guessing which Claude API traces belong to that player by comparing timestamps.

OpenTelemetry baggage removes the guesswork. Baggage is a set of key-value pairs carried in a request's W3C `baggage` header, and the Anthropic SDK sends it when the application's propagator writes it. Include an entry named `user.id` whose value is the end user's ID, and the request's API spans, the trace records produced by the Claude API, get `user.id` set to it.

Choose an opaque value such as `4f2a`. To protect user privacy, the API discards any `user.id` containing an email address, so a studio whose logins are emails should send an internal account identifier. The API also doesn't set `user.id` for organizations that have a HIPAA or FERPA data-handling restriction with Anthropic.